**"MUST filter" and other fixes for an overlooked Skill rule**

"MUST filter" is an example of stronger wording that can replace "always filter" in an Agent Skill's `SKILL.md` instructions. It is one possible fix when a Claude instance using the Skill misses a rule that the Skill mentions, such as writing a regional sales report query without filtering out test accounts. Other options that the authoring Claude instance might recommend are reorganizing the Skill to make the rule more prominent and restructuring the workflow section.